**`tags` and `linkedIssues` in TestDino manual-run payloads**

`tags` and `linkedIssues` are fields with a format requirement in TestDino's manual-run tools. The `testdino-manual-runs` skill, which belongs to the TestDino plugin and manages manual test execution runs, states it among its important details: "For create and update payloads, `tags` and `linkedIssues` must be JSON arrays." The rule applies to both kinds of payload, those that create and those that update.